**Inspecting a Bedrock session thread from the command line**

To view a Claude Managed Agents thread's events on Amazon Bedrock from a terminal, set `AWS_REGION`, `SESSION_ID`, `THREAD_ID`, `AWS_ACCESS_KEY_ID`, `AWS_SECRET_ACCESS_KEY` and `AWS_SESSION_TOKEN`, then run this curl command:

```bash
curl https://bedrock.$AWS_REGION.amazonaws.com/anthropic/v1/sessions/$SESSION_ID/threads/$THREAD_ID/events \
    -H 'anthropic-version: 2026-10-21' \
    -H 'anthropic-beta: managed-agents-2026-04-01' \
    --aws-sigv4 "aws:amz:$AWS_REGION:bedrock" \
    --user "$AWS_ACCESS_KEY_ID:$AWS_SECRET_ACCESS_KEY" \
    -H "x-amz-security-token: $AWS_SESSION_TOKEN"
```

The region is used twice, once in the host name and once in the AWS SigV4 signing option. The beta endpoint being called here is List Session Thread Events.